**Finding and Writing: Two Sides of the Slack Plugin for Claude Code**

The Slack plugin for Claude Code, in the partner-built/slack folder of Anthropic's knowledge-work-plugins repository, has five slash commands: `/slack:standup`, `/slack:channel-digest`, `/slack:summarize-channel`, `/slack:draft-announcement` and `/slack:find-discussions`. The last two make a useful comparison, because both accept a topic as their argument yet do opposite jobs. The plugin's two skills, which are sets of guidance rather than typed commands, divide along a similar line.

| | Finding | Writing |
|---|---|---|
| Command | `/slack:find-discussions <topic>` | `/slack:draft-announcement <topic>` |
| Result | Discussions about the topic, located across Slack channels | A well-formatted announcement, saved as a draft |
| Skill in the same area | slack-search | slack-messaging |
| What the skill covers | Effective search for messages, files, channels, and people | Well-formatted messages in mrkdwn syntax |

On the finding side, `/slack:find-discussions` is given a specific topic and reports where people have talked about it across Slack channels. The slack-search skill has a wider scope than discussions alone, since its guidance extends to locating files, channels, and people as well as messages.

On the writing side, `/slack:draft-announcement` produces new text: it composes an announcement on the given topic and stores it as a draft. The slack-messaging skill addresses how Slack messages should be composed so that they are well formatted, using mrkdwn, a formatting syntax for Slack message text.